A video-editing startup wants its agent's sandbox to run on the startup's own machines. Its developer, working on Claude Models on Google Cloud (Anthropic managed), plans to launch the ready-made worker with the `ant beta:worker` command and be finished in an afternoon.

Self-hosted sandboxes are the right feature, and they are in beta on this Anthropic-operated platform. A self-hosted sandbox needs a worker, the program that the developer runs on their own side. The ready-made routes to a worker are missing here: `ant beta:worker` isn't supported on Claude Models on Google Cloud (Anthropic managed), and neither are the SDK worker helpers.

The startup therefore writes its own worker against the Environments Work endpoints. The project estimate should include that code, along with Google Cloud credentials for authentication, since the worker uses those in place of an environment key.